**When an MCP tunnel release must not be deployed**

Two passes out of three is a failed result for a Claude Enterprise MCP tunnel release. Should the `tunnel-client` image, the `tunnel-gateway` image, or the Helm chart miss either its signature check or its provenance check in cosign, the engineer holds off on deploying and looks for the fix under "Verification fails". Only a full set of three verified artifacts clears the release for deployment by digest or for copying into a private registry.